`data_controls` ends two paths that set the encryption keys or buckets for Claude Models on Google Cloud (Google managed). Both are Admin API sensitive actions, requests sent with an access token by default, but the scopes differ. The first path below takes a token with `org:admin`. The second, which applies to one user profile and isn't under `/v1/organizations`, takes `user:developer` or `workspace:developer` instead.

```
POST /v1/organizations/providers/google/projects/{project_number}/data_controls
POST /v1/user_profiles/{user_profile_id}/providers/google/data_controls
```